Suppose you test OAuth for an MCP server behind a Claude Enterprise MCP tunnel. From a device that can reach the identity provider's authorization endpoint, you complete sign-in and give approval, yet claude.ai never lists the server's connector as connected. The expected result is missing, so sign-in isn't verified. Note what you saw go wrong, and match that symptom against the MCP tunnel sign-in troubleshooting entries.